Claude Code's self-hosted Agent Proxy allows some Anthropic hosts by default, so a session can reach them although no Claude Tag bundle allows them. Which ones depends on your organization and the kind of session. The proxy forwards these requests without adding a credential. The default includes:

- `*.frame.claudeusercontent.com`: the Artifact host, which also serves pages that people outside your organization publish
- `code.claude.com`: the Claude Code documentation
- `claude.com/docs`, `claude.com/blog`, and `claude.com/resources/articles`: `GET` and `HEAD` requests over HTTPS